# Decision guide: where a change to anthropic-sdk-php belongs

A change to the Anthropic SDK for PHP (GitHub repository anthropics/anthropic-sdk-php) is handled differently depending on what it touches. The repository's CONTRIBUTING.md covers four cases.

**Is it a change to the documentation?** The SDK's documentation lives at platform.claude.com/docs/en/api/sdks/php. The way to suggest a change to it is to open an issue.

**Is it a change to the SDK's own code?** Most of the SDK is generated code, meaning that a code generator produces it. A manual modification is kept from one generation to the next. The caution is that it may result in merge conflicts, where the manual patch and the generator's changes collide.

**Is it a new or revised example?** Put it in the `examples/` directory. The generator will never modify what that directory contains, so every file in it can be freely edited, and new files can be added.

**Does the change need to be released?** The SDK is distributed through Packagist as the package `anthropic-ai/sdk`. Changes that go through the repository's automated release PR (pull request) pipeline should be published to Packagist automatically. For changes that were not made through that pipeline, you may want to make the release manually.

| Kind of change | What to expect |
|---|---|
| Documentation | Suggest it in an issue |
| Generated code | Persists, with possible merge conflicts |
| `examples/` | Never modified by the generator |
| Release | Should be automatic via the pipeline, otherwise possibly manual |